**Q: Our firewall team wants a list of hosts for the remote Microsoft 365 connector. Do laptops need to reach Microsoft Graph too?**

No, user devices do not need egress to `graph.microsoft.com`. The remote Microsoft 365 connector is hosted by Anthropic, and its connector service calls Microsoft Graph from Anthropic's infrastructure.

What Claude Desktop on 3P does need, on top of its base egress hosts, is outbound HTTPS access to two hosts:

| Host | Purpose |
| - | - |
| `login.microsoftonline.com` | Microsoft Entra sign-in |
| `microsoft365.mcp.claude.com` | The connector service |

If your deployment uses a different connector service hostname, as FedRAMP and GovCloud deployments do, substitute that hostname for `microsoft365.mcp.claude.com` in the request to your firewall team.